Keeping an undocumented body field together with the rest of a request's parameters is possible in the Anthropic Go SDK for the Claude API. One approach passes `option.WithJSONSet()` as a request option alongside the call. The other works on the params struct itself, meaning the typed object you hand to a method like `client.Messages.New()`. The method to call on that struct is `SetExtraFields`, and it applies to the JSON request body.